A solar installer's quoting agent was stopped and started again within two minutes while an engineer checked a pricing bug. The engineer assumes that this brief hold gave every session's roof layouts a fresh retention period.

On Kubernetes, self-hosted Claude Managed Agents takes the idle limit for session files from `dispatcher.retentionDays`. A pause restarts those days from zero only if the dispatcher recorded the pause. The dispatcher checks every 5 minutes, so a two-minute pause may have fallen between checks. It also records a pause only while the setting is above `0`.

To reset idle time without relying on that, an administrator sends an update session request with no changes to each idle or `paused` session. Operators who aren't on the latest release should also check whether this setting can delete files during a pause.